# The sandbox and its network boundary in Claude Managed Agents

In Claude Managed Agents, which is in beta under the header `managed-agents-2026-04-01`, the place where an agent works is set by an *environment*. The environment defines the sandbox, and it comes in two kinds: a cloud sandbox managed by Anthropic, selected with `"type": "cloud"`, or a self-hosted sandbox that runs tools on your own infrastructure.

The following call in the Anthropic Python SDK creates the cloud kind:

```python
from anthropic import Anthropic

client = Anthropic()

environment = client.beta.environments.create(
    name="scripts-env",
    config={
        "type": "cloud",
        "networking": {"type": "limited", "allow_package_managers": True},
    },
)
```

## Work inside the sandbox

Code executing under this configuration can reach public package registries and code hosts, because package managers are allowed. File writes and bash commands take place in the sandbox. Consider a coding agent on `claude-opus-5-6` that is asked, in a single message, for the first 20 Fibonacci numbers saved to `fibonacci.txt`. It creates a Python script using the `write` tool, executes the script through `bash`, and calls `bash` a second time to verify the output file. The web plays no part in that task.

## Tools outside the sandbox

Web search and web fetch are different, as they run outside the sandbox. Their location does not free them from the environment's rules. With `limited` networking, the `allowed_hosts` list covers them as well, and an empty list means that they deliver neither pages nor search results. The environment above names no hosts, so both tools would return nothing there even though package registries are reachable. An agent that relies on searching or fetching needs the hosts it uses added to `allowed_hosts`.